Three, seven and fourteen days are lifecycle periods on an Enterprise Frontier Safeguards (EFS) S3 bucket. Noncurrent versions in `slab/` and `media/`, and in the matching folders under `safeguards-data/`, last 3 days. Unfinished multipart uploads are aborted at 7 days, and daily inventory reports in Parquet format expire at 14. The bucket is versioned, blocks all public access, uses `BucketOwnerEnforced` ownership, and encrypts by default with `aws:kms` under a symmetric, rotation-enabled key. The EFS CloudFormation template defines it as `RetentionBucket`.

```yaml
- Id: anthropic-abort-incomplete-multipart
  Status: Enabled
  AbortIncompleteMultipartUpload:
    DaysAfterInitiation: 7
```